Before quoting a client, Aisha, a consultant, needs to size a job: wrapping all of Zoom's phone number features in a small library. She asks how many calls there are and how they are grouped.

According to the Number Management reference in the Zoom plugin of Anthropic's `anthropics/knowledge-work-plugins` repository, the Zoom Number Management API has 28 endpoint operations across 17 path templates and 6 tags. A tag is a group of related operations. The counts per tag are:

| Tag | Operations |
|---|---|
| Cloud Peering Provider Exchange | 5 |
| Phone Numbers | 6 |
| Phone Plan | 1 |
| Setting | 4 |
| SMS Campaigns | 4 |
| SMS Consent | 8 |

There are more operations than paths because one path can accept several methods; `/number_management/numbers`, for example, takes both GET and DELETE. SMS Consent is the largest group and Phone Plan the smallest.